A site reliability engineer named Hana is writing her team's onboarding wiki. A coworker told her there is a guide for people promoting Claude Code to their colleagues, so she opened the Claude Code docs, landed on https://code.claude.com/docs/en/champion-kit, and found only a one-line description and a link. She wondered whether the page had failed to load fully.

Nothing is missing. The guide is the Claude Code Champion kit, a playbook for engineers advocating Claude Code internally, and it is hosted on claude.dev. The Claude Code docs page describes it briefly and links out to it there. To read the kit itself, Hana follows that link or goes straight to this address, which she can also put in the wiki so teammates arrive directly:

```
https://claude.dev/champion-kit/
```